The Intuit Accountant Suite plugin for Claude supports moving from one client to another without leaving the conversation. Its marketplace listing says that users can switch between clients in one conversation with the same role-based access, meaning access determined by the user's role. A person handling the books of several clients can work on one, then turn to the next, and their access stays governed by that same role.